Thinking, streaming and caching are the three areas to configure on a model gateway before you restart self-hosted Claude Managed Agents servers to use it.

* **Thinking:** in Claude API requests, forward the entire `anthropic-beta` header and the `thinking.block_binding` field, which let models keep their earlier thinking.
* **Streaming:** relay streamed replies as they arrive, or long replies can fail.
* **Caching:** add no `cache_control` breakpoints under the default provider, and no more than one under the `gateway` provider. Exceeding that can make some turns fail.